**Finding when a repository joined a scan project**

Adding a repository to a Claude Security scan project produces an entry in the Claude Compliance API activity feed at `GET /v1/compliance/activities`. The feed identifies the repository by its asset ID, a value like "asst_..." in `asset_id`, and the project it was added to by a value like "spj_..." in `scan_project_id`. The `actor` and `workspace_id` fields are included too. This entry is the `ClaudeSecurityScanProjectAssetAdded` object, whose type, `claude_security_scan_project_asset_added`, can be used as a filter:

```
GET /v1/compliance/activities?activity_types[]=claude_security_scan_project_asset_added
```